**Answering product questions from Commerce Layer data**

Questions about products map to named tools when Claude works with Commerce Layer data. Best sellers per market correspond to `best-selling-products-by-market`, and buyers of one item to `customers_that_bought_a_specific_product`. Items purchased together have `frequently-bought-together-products`, and a separate tool named `fbt` is listed too. Recent carts holding a given product in a given market match `last-carts-with-a-specific-product-from-a-specific-market`, while product counts per order, by country, match `number-of-products-per-order-by-country`. The plugin supplying them is Commerce Layer Metrics, an MCP server in the Claude marketplace.